**`created_at` and `updated_at` on a compliance review case**

`created_at` on a compliance review case, as returned by the Claude API's beta List Review Cases endpoint (`GET /v1/compliance/review/cases`), records when Anthropic sent the case. The time allowed for a response begins at that moment. `updated_at` records the case's last change, and three events move it: Anthropic sending the case, the case closing, and Anthropic sending a notice about the case. Both are date-time strings.

```json
{
  "created_at": "2019-12-27T18:11:19.117Z",
  "updated_at": "2019-12-27T18:11:19.117Z"
}
```